A biotech lab's status board polls for recently changed cloud sessions in Claude and is told to slow down, although its total traffic is far below the per-minute figure the developer planned around.

The Claude Compliance API's shared limit of 600 requests per minute per parent organization is only one source of a 429. Some requests also count against further limits kept for each parent organization:

- The remote session endpoints, which cover sessions running in the cloud, have a second request budget.
- The remote session list has a lower limit when called with `order_by=updated_at`.
- The Security posture endpoint has its own lower limit.
- A separate delete budget can be exhausted by project or file deletes in the new projects experience.

The board lists remote sessions with `order_by=updated_at`, so the first two apply to it. It should wait the seconds in `retry-after` before retrying.